The fast decision tree in the Zoom plugin's Meeting SDK Android runbook maps symptoms to likely causes. For 401 or signature errors, it points to three suspects: the backend signature claims, time skew, or a mismatch in app credentials. The signature here is the backend-generated Meeting SDK signature/JWT. The runbook is part of the partner-built Zoom plugin for Claude in the anthropics/knowledge-work-plugins repository.